**New to MCP: what kind of auth goes on a server I'm connecting to Claude through a tunnel?** We're on Claude Enterprise, and I'd like to get this right the first time.

Require OAuth on it, and on every other MCP server you reach through the MCP tunnel, implemented as the [MCP authorization specification](https://modelcontextprotocol.io/specification/2025-11-25/basic/authorization) describes. The tunnel's other layers, the connect token and the TLS session, protect the trip from Anthropic to your proxy. OAuth does a separate job: once traffic has arrived at the server, sign-in is what keeps it from using your MCP tools without authorization. Also check whether your setup needs OAuth sign-in configured through the tunnel, since some do.